**Separating Claude's text from its tool requests in Ruby**

A Claude response can mix prose with requests to run tools, and an MCP (Model Context Protocol) client must tell them apart. The Ruby tutorial client first describes each server tool to Claude as a hash of `name`, `description` and `input_schema`. It then uses a `case` on every returned block: text is collected for display through `Anthropic::Models::TextBlock`, and tool requests are queued through `Anthropic::Models::ToolUseBlock`.

```ruby
response.content.each do |block|
  case block
  when Anthropic::Models::TextBlock
    final_text << block.text
  when Anthropic::Models::ToolUseBlock
    tool_uses << block
  end
end
```